Imagine deploying the tunnel stack for a Claude Enterprise MCP tunnel with Docker Compose on one Linux host. The host may access `api.anthropic.com` and may receive a setup token, the key of the certificate authority (CA) is allowed to sit in the deployment, and no clusters need a shared CA. Neither Kustomize nor `kubectl apply` is involved. With all four reasons for your own certificates absent, the option to pick is the setup token, and the stack's setup component creates the CA and issues the server certificate.